An operations engineer at a freight-tracking company is writing a small shell script that pulls Claude token counts over plain HTTP. He has a credential and the URL `GET /v1/organizations/analytics/usage`, and he needs to know what else each call must carry.

That endpoint belongs to the Usage and Cost Analytics API on Claude Platform, which is in beta. Every request to it needs two headers besides the credential: an `anthropic-version` header, and this beta header:

```text
anthropic-beta: analytics-usage-cost-2026-08-24
```

The rule covers `GET /v1/organizations/analytics/cost` as well. With direct HTTP calls, his script has to set both headers itself each time. If he switches to Anthropic's SDK or to the `ant` command-line tool, that work disappears, because both send the two headers automatically. In the Python SDK, the call is `client.beta.organization.analytics.usage.list(...)`.